Claude, GPT or Gemini: the choice of which model powers a support team's AI is left to the customer on one helpdesk platform in the Claude marketplace. Performance and cost information for each of the models is published by the vendor. That platform is Richpanel, which describes the model choice and the published data on its Richpanel AI listing.